**How to run a non-default Python, Node.js or Ruby version in a Claude Managed Agents cloud sandbox**

Cloud sandboxes in Claude Managed Agents (beta) are the Anthropic-managed Linux containers used by `cloud` environments. Three of their languages come in several versions. The bare commands `python3`, `node` and `ruby` run the default of each, and the way to reach another version differs by language.

**Python.** Versions 3.10, 3.11, 3.12 and 3.13 are installed, and `python3` runs 3.11. Call another version by its own command. The package managers are pip, uv and Poetry.

```bash
python3 script.py      # Python 3.11
python3.12 script.py   # Python 3.12
```

Check the imports before changing versions. The common libraries are installed for the default interpreter alone: NumPy, pandas and Matplotlib for data, and openpyxl, python-docx, python-pptx and pypdf for documents. A pandas script should therefore run under `python3` to use the pre-installed copy.

**Node.js.** The `node` command starts as Node.js 22. Node.js 24 is also present, and sourcing a script switches the current shell to it. You can manage packages with npm, Yarn, pnpm or Bun.

```bash
source use-node-24
node app.js            # Node.js 24
```

**Ruby.** Versions 3.1, 3.2 and 3.3 are installed with Bundler and RubyGems, and `ruby` defaults to 3.3. Each other version has a `use-ruby-*` script on `PATH`. Source the script for the version you want, and the current shell changes over.